A connector whose `tool_policies` include `*` with `max_permission` `blocked` is a switched-off connector, and every switched-off connector has that entry. Here `*` is the connector-wide default among the tool limits the owner sets. A `blocked` entry for one named tool does not by itself turn the connector off. The beta Claude Connectors API, for Claude Enterprise organizations only, reports this owner-controlled on/off state in the boolean `enabled` field.